Bug triage at a game studio is handled by a long-running agent on `claude-opus-5-6`. One request looked odd in review: output tokens were higher than the visible text suggested, the reasoning disappeared partway through, and old tool results stayed in place.

A single cause can explain all of it. The agent uses strict tool use on the Claude API (`strict: true`, which holds tool inputs to a JSON Schema). If a strict call doesn't match its schema or names a client tool absent from the request, the remainder of that request can change. Thinking that isn't returned can still count toward the output token limit, and further thinking blocks might not appear. Compaction at a token threshold and tool result clearing might not run again until the next request. The agent's code shouldn't assume either one fired mid-request.